**How to hand back a finished `/claude-api hillclimb` run**

The `/claude-api hillclimb` workflow improves a Claude-powered app round by round against a fixed eval. Once the loop stops and the winning version is in place, three deliverables close it out.

**1. Run the held-back slice, if there is one.** A run that chose the optional three-way split still has an unused test slice. Score it now on just the baseline and the winning version.

**2. Rewrite `narrative.md` one last time.** Keep the final status table at the top. Beneath it goes an executive summary in four parts, in this order:

```markdown
(final status table)

**Recommended change**
**Versus baseline**
**Why trust this**
**What else was tried**
```

**3. Regenerate `report.html`.** Build it a final time, after the narrative, using either the full or the lite builder. This file is where the user goes for per-case detail. The full version offers a viewer for transcripts, while the lite version leads to trace files.

**4. Write a short text report.** This can be produced in parallel with the other files. If the user wants a pull request, the report goes in the PR description. Otherwise, save it as a markdown file. Treat it as a companion to `report.html` and not as a replacement: link there for transcripts or traces and for individual cases, and do not copy that material inline.

| Deliverable | Job |
|---|---|
| `narrative.md` | Status table plus four-part summary |
| `report.html` | Per-case detail, transcripts or trace files |
| Text report | Short companion in the PR or a markdown file |